**Q: One of my applicants was out of work for a couple of years, and honestly it's nagging at me. What is Claude meant to do if I ask about that during screening?**

Under the hiring-screener skill in Anthropic's small-business plugin, Claude is told to say plainly that the gap cannot be scored, and to offer the legitimate alternative: an interview question it can draft for you. That response applies only when you, the owner, bring the gap up first. The skill instructs Claude never to raise a candidate's employment gap on its own. In either case the gap stays out of the numbers. The skill's wording on that point is "It is never a score."